Every follow-up request in a typical tool loop repeats the conversation so far, so a client's running token tally includes content that was already sent. The model's own count follows a different rule: it reflects what the model has processed in the current agentic loop, and the two numbers might not match. Trying to reproduce the model's count on the client is the weaker strategy; a generous allowance that claude-sonnet-5-6 paces itself against works better. The count in question is the task budget countdown, part of a Claude API beta (header `task-budgets-2026-03-13`).